**`retrieve` versus `list` on `client.organization.plugin_marketplaces`**

`client.organization.plugin_marketplaces.retrieve()` in the Anthropic Python SDK takes one marketplace ID, calls `GET /v1/organizations/plugin_marketplaces/{marketplace_id}`, and returns that single plugin marketplace. Its sibling `list()` returns many, and its result loads further pages by itself as the loop advances. Both belong to the Plugins API, which is limited to Claude Enterprise organizations, and both use the `read:plugins` scope on an Enterprise Admin API key.

```python
client = anthropic.Anthropic()

marketplace = client.organization.plugin_marketplaces.retrieve(
    "marketplace_01Lp8uM5qS1yG6tV3aW4kQ7r"
)
print(f"name: {marketplace.name}")

for m in client.organization.plugin_marketplaces.list(owner_type="organization"):
    print(f"{m.id}: {m.name}")
```